A nightly job at a logistics company collects Claude Code activity for several hundred developers. Marisol, who maintains it, notices that each response carries only 20 records, so the job makes many calls to gather one day.

Twenty is the default page size of the Claude Code Usage Report, the beta Claude API endpoint `GET /v1/organizations/usage_report/claude_code`. The optional `limit` query parameter sets how many records come back per page, and it accepts values from 1 up to 1000. Marisol raises it to the maximum:

```bash
curl -G https://api.anthropic.com/v1/organizations/usage_report/claude_code \
    -H 'anthropic-version: 2026-10-21' \
    -H "Authorization: Bearer $ANTHROPIC_API_KEY" \
    -d 'starting_at=2026-07-01' \
    -d 'limit=1000'
```

A day with more than 1000 records still spans several pages, so her job keeps checking the response's `has_more` field, which is true when further records exist beyond the current page.